**What decides content and page placement for a tiered science lesson**

When a science lesson is adapted into below, at and above proficiency-level versions, the content and the page that carries each piece have to be settled. In Anthropic's anthropics/k12-teacher-skills repository on GitHub, that job belongs to the science mapping in the science reference file of the `k12-lesson-differentiation` skill. Layout falls outside its scope. The rule reads: "Every path writes this into `differentiation.json` (5a); otherwise it decides content and which page carries it, never layout." No path through the skill is exempt from writing it.